**`CLAUDE_CODE_PLUGIN_DIR_WATCH` in Claude Code**

`CLAUDE_CODE_PLUGIN_DIR_WATCH`, set to `0`, turns off the reloading of mods in headless Claude Code sessions. Claude Code 2.1.321, released November 9, 2026, changed headless sessions so that mods in `.claude/skills` are reloaded when their files change. Without the variable set to `0`, editing one of those files causes the reload.

```
CLAUDE_CODE_PLUGIN_DIR_WATCH=0
```